Claude Cowork is a desktop app for doing knowledge work, and its plugin schema is shared with Claude Code's plugin system. The component types are not equally common in Cowork, however. Anthropic's create-cowork-plugin skill notes that Cowork users will usually find skills the most useful, and it marks agents as uncommonly used and hooks as rarely used there.